**Q: A while back I pasted a huge error log into Claude Code along with some question. I can't recall how I phrased the question at all, only a word or two from the log. Any way to dig that prompt up?**

Search on the paste itself. Press `Ctrl+R`, which opens Claude Code's reverse history search, and type a word that appeared in the pasted text. If you remember the log mentioned `timeout`, for instance, type that, even though it wasn't part of what you wrote yourself.

Finding a prompt by its long pasted content this way requires Claude Code v2.1.314 or later, so check your version if nothing turns up.